`sandbox.credentials.sigv4` is a Claude Code setting that tells the sandbox proxy how to treat three kinds of AWS request it can't re-sign. Its keys are `streaming` for aws-chunked streaming uploads, `presigned` for presigned URLs, and `sigv4a` for SigV4A asymmetric signatures. It affects only requests signed with the placeholder access key ID of a masked AWS credential pair, meaning a pair whose real values sandboxed commands see only as stand-ins. The key belongs in user settings (`~/.claude/settings.json`) or in managed settings that an organization deploys.